Analytics Chat, the Enterprise plan feature for asking Claude about an organization's usage, opens in two steps. First, the user selects Analytics in Claude's left sidebar. Second, the user selects the Analytics Chat tab. From there, questions can be asked in plain language. Access belongs to users who can see the All activity view under Analytics.